**Claude for Small Business: where does it run, and how do I get started?**

It's a plugin, and it runs in Claude Cowork. Getting started takes four steps. First, install the Claude for Small Business plugin. Next, run the onboarding command:

```
/smb-onboard
```

After that, connect the tools your business uses, such as Shopify, Gusto or Square, which are among the plugin's integrations. The last step is to pick a task for Claude to do.